**I pay for a Claude plan. Can the Claude Security GitHub Actions job just sign in with that?**

No. A paid plan works for the Claude Security plugin's scans in a Claude Code session, but the GitHub Actions job can't sign in with one. The job needs two things:

* A GitHub-hosted Linux runner on GitHub.com
* Anthropic API access or a third-party provider

The plugin's GitHub Actions guide, in the `plugins/claude-security` folder of the `anthropics/claude-plugins-official` repository, walks through adding the workflow and creating a credential for this job alone. Scans count toward the account that owns the job's model credential. Use the job only where you trust everyone who can push, since anyone who adds to a pull request's branch can make it send model requests on that credential.